Assembled, the support operations platform that uses Claude, was working on using large language models (LLMs) to take language barriers out of global support delivery, co-founder John Wang said in Anthropic's case study of the company. He called support time-consuming and expensive work, especially at a global scale. According to the case study, Assembled aims through its work with Anthropic to turn customer support from a cost center into a strategic advantage.